Three co-founders of a gardening-advice app cannot agree on the one number everyone should watch. One favors downloads, another revenue, the third something about usage.

The metrics-review skill in Anthropic's Product Management plugin (repository anthropics/knowledge-work-plugins) calls this number the North Star metric and defines it as "the single metric that best captures the core value your product delivers to users." It gives four qualities the metric should have:

- **Value-aligned**: it moves when users get more value from the product.
- **Leading**: it predicts long-term business success, such as revenue and retention.
- **Actionable**: the product team can influence it through their work.
- **Understandable**: everyone in the company can understand what it means and why it matters.

The founders can hold each candidate against the four. For downloads, the first question is whether the count rises when gardeners get more value from the app.